**Q: How should an Agent Skill spell out a tool that lives on an external server so Claude can actually find it?**

For an MCP (Model Context Protocol) tool, always write the fully qualified name: the server name, then a colon, then the tool name. The format is `ServerName:tool_name`.

Suppose the `GitHub` server provides a tool called `create_issue`. The bare `create_issue` is the form to avoid, and the instruction in your Skill should read:

```markdown
Use the GitHub:create_issue tool to create issues.
```

The prefix is there to prevent "tool not found" errors. When it is missing, Claude might fail to locate the tool, and that risk grows when several MCP servers are available. Apply the format to every MCP tool mention in the Skill.